Nutrition data for a pet-food comparison site is pulled from label text by Claude, thousands of products at a time, in a fixed schema. The loader trusts anything marked successful, until one record with the wrong shape breaks a product page.

With the Message Batches API, a `succeeded` result deserves one more check when the request uses structured outputs, the feature for getting responses that follow a schema you supply. In rare cases the result might not match that schema. On models later than Claude 5.5, a stop reason can signal when this has happened. The stop reason is the message's `stop_reason` field, so the loader should inspect it before using the content. In Python:

```python
import anthropic

client = anthropic.Anthropic()
for result in client.messages.batches.results("msgbatch_01HkcTjaV5uDC8jWR4ZsDV8d"):
    if result.result.type == "succeeded":
        print(result.custom_id, result.result.message.stop_reason)
```